**Replaying into a fresh thread fixed my `thread_not_found`, then the next async result hit the same 404. Why did it work only once?**

The replay succeeded because it was a create request, the request that starts a message thread in the Claude Messages API. A create request accepts every async tool result that a request without `thread` accepts, so the result that the old thread rejected went through.

Nothing about that protects later results. The new thread can expire too, and on some threads each request with a later result returns the error again. Build the replay as a reusable recovery path. If most of your late results would outlive the thread, send the conversation without `thread`.